A backend developer for a language-exchange app is writing the code that admits members to Zoom conversation sessions. He has to decide how long each entry pass stays valid and which timestamps to put in it.

The Zoom plugin in Anthropic's knowledge-work-plugins repository has a Meeting SDK authorization reference that recommends short-lived tokens for security. The Meeting SDK's JWT (JSON Web Token) signature carries `iat` (issued at), `exp` (expiration) and `tokenExp` (token expiration). The recommended values are these:

```javascript
const iat = Math.floor(Date.now() / 1000) - 7200; // 2 hours in the past
const exp = Math.floor(Date.now() / 1000) + 10;   // 10 seconds from now
```

In the payload, `tokenExp` is set to the same value as `exp`, written `tokenExp: exp`. The reference explains that backdating `iat` satisfies Zoom's requirement that `exp - iat >= 2 hours`, while the token still expires 10 seconds after it is generated.